**Fields of a `plugin_version` object**

In an example response from List Plugin Versions (Anthropic's Plugins API, Claude Enterprise organizations only), a version has `type` set to `"plugin_version"` and an `id` starting with `pluginver_`. Its other fields are `components`, `content_scan`, `created_at`, `created_by`, `description`, `display_name`, `manifest_version`, `plugin_id`, `reach` and `release_notes`. Two of them are nested as shown:

```json
"components": [
  { "description": "description", "name": "review-pr", "type": "skill" }
],
"content_scan": {
  "assessment": "warn",
  "reason": "credential_exposure",
  "status": "completed"
}
```